Keeping a record of past restrictions and bans on an end customer is up to you on Claude Platform. For example, a restriction you saw on a user profile last week will no longer be listed there if it has ended since. Save each action in your own storage when you read it if you want to look back later, because ended actions are removed from the profile's `enforcement_actions` list.